**Starting a new message thread from an existing one**

A conversation on a Claude API message thread (beta; later requests send only new messages) can move to a new thread, such as one that uses a different `system`. The SDK helper packages what is needed, its fields and every message, in one value that the helper-creating method accepts. Only the Ruby SDK includes request options in that value, and elsewhere you pass them a second time. The value is `$thread->params()` in PHP, `thread.params()` in Java, `thread.Params` in C# and Go, and `thread.params` in Python, TypeScript and Ruby.